**Pulling an organization's Academy enrollments (Anthropic TypeScript SDK, beta)**

A script that reports on Academy enrollments for an organization gets its data from GET /v1/organizations/academy/enrollments. When the request goes through the Anthropic TypeScript SDK, the result has the type `BetaAcademyEnrollmentsPageCursor`. Only a params object is passed, and the beta method to call is `list` on `client.beta.organization.academy.enrollments`.

```ts
const enrollments = await client.beta.organization.academy.enrollments.list({ ...params });
```